**List Environments on Google Cloud (Anthropic managed)**

Google Cloud (Anthropic managed) exposes the Claude API's beta List Environments method through `claude.googleapis.com`. The URL contains the project, the location `global` and the workspace ID, and ends in `/invoke/v1/environments`. Authentication is a bearer token printed by `gcloud auth application-default print-access-token`. The request also sends the API version and the Managed Agents beta header.

```bash
curl https://claude.googleapis.com/v1/projects/$ANTHROPIC_GOOGLE_CLOUD_PROJECT/locations/global/workspaces/$ANTHROPIC_GOOGLE_CLOUD_WORKSPACE_ID/invoke/v1/environments \
    -H 'anthropic-version: 2026-10-21' \
    -H 'anthropic-beta: managed-agents-2026-04-01' \
    -H "Authorization: Bearer $(gcloud auth application-default print-access-token)"
```